A freight-quote agent sits behind an outbound proxy that quietly resends failed requests, and both the web server and a nightly job renew shippers' Claude credentials. Occasionally a shipper gets disconnected and has to be set up again.

This matches a rule of Linked billing in Claude Platform OAuth (a Beta Service): a customer's refresh token, resent more than 30 seconds after its first use, ends the connection. Three changes keep a used token from going out late:

- Disable automatic retries for the refresh request, in the HTTP client and in the proxy.
- Let one service do the refreshing, one refresh at a time per customer. Replicas of that service share a lock, held from reading the customer's stored tokens until the new ones are stored.
- Save the new refresh token first, and only then use the new access token.